Anyone who missed a Model Context Protocol (MCP) meeting on financial services can look in the Meeting Notes category of GitHub Discussions. The discussion that carried the agenda, or a link to the agenda, ahead of the meeting also receives the notes, with a deadline of 48 hours. MCP meeting governance sets these requirements, and the Financial Services Interest Group (FSIG) follows them.